Google Cloud (Google managed) and Google Cloud (Anthropic managed) each have their own endpoint for Claude's beta token counting, which measures a Message's tokens without creating it. The Google managed one is hosted on `aiplatform.googleapis.com`:

```bash
https://aiplatform.googleapis.com/v1/projects/$ANTHROPIC_VERTEX_PROJECT_ID/locations/global/publishers/anthropic/models/count-tokens:rawPredict
```

The Anthropic managed one is hosted on `claude.googleapis.com` and includes a workspace ID:

```bash
https://claude.googleapis.com/v1/projects/$ANTHROPIC_GOOGLE_CLOUD_PROJECT/locations/global/workspaces/$ANTHROPIC_GOOGLE_CLOUD_WORKSPACE_ID/invoke/v1/messages/count_tokens
```